**Comparing EDEN-AMP and EDEN-Immunogenicity**

The EDEN by Basecamp Research connector gives Claude two capabilities of EDEN, Basecamp Research's biological foundation model. Both are for research use only. One generates new candidates, and the other predicts a property of an antigen.

| | EDEN-AMP | EDEN-Immunogenicity |
|---|---|---|
| Task | Antibiotic design | Vaccine target prioritisation |
| What it does | Generates novel antimicrobial peptide (AMP) candidates | Predicts the probability that a protein-coding antigen will trigger an immune response |
| Result reported by Basecamp Research | 97% of EDEN-designed AMPs are active in the lab | AUROC of 0.85 on external validation data |

**EDEN-AMP.** The peptide candidates come with predicted potency against 11 drug-resistant bacterial strains. Three of the 11 are MRSA, Acinetobacter baumannii and Pseudomonas aeruginosa. Besides the 97% lab-activity figure, Basecamp Research reports an animal result: one candidate showed efficacy in mice comparable to last-resort antibiotics. That finding concerns a single candidate, tested in mice.

**EDEN-Immunogenicity.** This capability makes its prediction from EDEN embeddings, the numerical representations the model produces. AUROC, the area under the receiver operating characteristic curve, measures how well a predictor separates positive cases from negative ones, and the 0.85 figure was obtained on external validation data. Basecamp Research claims that the capability reduces weeks of empirical target selection to a single workflow.

The headline numbers measure different things and cannot be ranked against each other. The 97% describes lab activity of designed peptides, while the 0.85 describes the quality of an immunogenicity prediction.